**Q: I assumed each Anthropic SDK keeps its own language-specific version of the streaming accumulator test data, so the PHP fixtures would be tailored to PHP. Is that right?**

No. The `fixtures/README.md` file in anthropics/anthropic-sdk-php says that the shared accumulator snapshot fixtures are "byte-identical across every Anthropic SDK". These files are table-test cases for the streaming accumulator, the code that folds `message_*` / `content_block_*` events into the message that the non-streaming endpoint returns. The copy in the Anthropic SDK for PHP is therefore not a PHP adaptation. According to that README, the captured streams and expected messages in the PHP repository match those in the other Anthropic SDKs byte for byte.